A 404 while downloading an agent's output in Claude Managed Agents often means the file ID was captured too early. When a run settles, its output files get re-finalized and each receives a new `file_id`, which can leave an ID taken mid-run failing on `/content`. The remedy given by the launch-your-agent skill's API reference is to re-list, and the prevention is to wait for session `status` `idle` before listing at all. The files in question are those the agent wrote to `/mnt/session/outputs/`.